Half of a market summary had already been written when the model refused, and the analyst's script would rather keep that text than start from nothing on a second model.

In the Claude API, a retry that carries the beta `fallback_credit_token` from the refusal's `stop_details` can use the appended-assistant form. The request body stays the same, with one `assistant` message added at the end. That message contains the partial text, with trailing whitespace stripped from its final text block, plus the paired server-tool blocks that streamed before the refusal.

Ending a request with a partial `assistant` turn is called prefill. On a model that otherwise disallows prefill, the token authorizes that one prefill.

Requests that set `output_format` or a forced `tool_choice` cannot use this form. The token's usual rules still apply: same organization, workspace and platform, an eligible fallback model, and redemption within 5 minutes.